The founder of a small software-as-a-service startup is choosing a language model to embed in his product and wants to hear why another SaaS company picked the one it did. Tytus Gołas, CEO of the e-commerce customer service platform Tidio, explained his company's choice in Anthropic's customer story. "ChatGPT wasn't a good solution for us," he said. "We needed something more sophisticated and developer-friendly that we could integrate into our system. Then we found Claude and fell in love." Gołas named three things Tidio valued: "We loved the quality, design, and attention to building a solution for SaaS creators." These are his assessments of Tidio's own evaluation. Tidio went on to build its Lyro AI agent on Claude.